The Tabs MCP connector is listed in the Claude marketplace on claude.com. It lets AI assistants like Claude query a user's billing, revenue and contract data through the Model Context Protocol, abbreviated MCP. The listing carries an "Add to Claude" link and the Tabs tagline, "Make complex revenue simple at scale."